The daily spending chart for a school-timetable assistant looks scrambled. The busiest day appears first, and the weekends, when nobody uses the tool, are missing altogether.

Both effects come from how the beta Usage and Cost Analytics API on Claude Platform orders its results on `/v1/organizations/analytics/cost` and `/usage`. Rows are ranked by `order_by`, largest first, which suits a "top spenders" list. For a time series, set a bucket width and pass `order_by=time`. That puts the newest bucket first, and `order=asc` reverses it to oldest first, the order a left-to-right chart needs:

```
time_bucket_width=1d&order_by=time&order=asc
```

A bucket width also requires `ending_at`. The missing weekends are expected, because an empty bucket has no row at all. The charting code should build the full list of dates itself and fill in the days that have no row.